# Keep, change or arrange: sorting a Claude Opus 5 integration before a Claude Fable 5.2 switch

**Keep as is.** Claude Fable 5.2 follows the Messages API and tool use patterns of Claude Opus 5. Logic built around a 1M token context window, 128k output tokens or the 512-token prompt caching minimum stays valid. Mid-conversation system messages still work, and the limits on prefill and sampling parameters still apply.

**Keep or simplify.** Fast mode (`speed: "fast"`) is a research preview on Claude Opus 5 and depends on the `fast-mode-2026-02-01` beta header. Messages API requests to Claude Fable 5.2 on the Claude API don't need the header, and sending it does no harm. Claude Mythos 5.2 likewise supports fast mode in Messages API requests with no header.

**Change.** Remove `speed: "fast"` in Claude Managed Agents, and remove it for any target model missing from the fast mode availability list. Also change forced tool choice, the `tool_choice` values `any` and `tool`. Claude Opus 5 accepts both, and Claude Fable 5.2 rejects both with a 400 error. Use `auto` with an explicit instruction and `strict: true` tools, or use JSON outputs. The same replacement applies to Claude Mythos 5.2. In an organization with customer-managed encryption keys, these two models lack strict tool use and JSON outputs, so rely on `auto` and the instruction, and check tool input in your own code.

**Arrange outside the code.** Claude Fable 5.2 needs 30-day data retention. A legacy zero data retention (Legacy ZDR) arrangement covers Claude Opus 5, but it covers Claude Fable 5.2 only with express authorization from Anthropic. Without 30-day retention for the organization or workspace, the Claude API returns a 400 `invalid_request_error`.